Teams that deploy the MCP tunnel stack in Claude Enterprise with Argo CD and their own certificate authority (CA) have to decide where the CA's Secret lives. The answer is somewhere other than the Application's manifests. Placed among them, the Secret could disappear when Argo CD performs a prune or a cascading delete.